**We call Claude through a cloud provider. I figured browser use was a beta limited to Anthropic's own API. Is that right?**

No on both counts. The browser use tool (`browser_toolset_20260801`), which lets Claude work with webpages in a browser that your application runs, has stable status on each of these platforms:

- Claude API
- Amazon Bedrock
- Amazon Bedrock (bedrock-runtime)
- Claude Platform on AWS
- Claude Models on Google Cloud (Anthropic managed)
- Claude Models on Google Cloud (Google managed)
- Microsoft Foundry

What is in beta is the browser toolset class in the Python and TypeScript SDKs, which is separate from the tool's own status. The tool also isn't currently available in Claude Managed Agents.